An engineering lead named Gareth worries about what his team's plugin tests cost on every pull request. His workaround was to cut each test down to a few turns and a short timeout. Now the longer tasks get cut off before they finish.

Claude Code's `claude plugin eval` has a flag meant for this: `--max-cost-usd`. Every eval run and every judge grader is a real model call on the account, counted against the plan's usage or the API bill, and `--max-cost-usd` serves as the cost ceiling. When the command reports a cost, the figure is a list-price estimate of those calls.

The case fields `max_turns` and `timeout_seconds` should fit the task instead. Their defaults are 10 turns and 300 seconds. Gareth removes his tight values, raises them for cases that need more room, and adds `--max-cost-usd` to the CI command.